Malformed arguments kept crashing the order function of a custom-furniture shop's chat assistant, so its developer added `strict: true` to the tool. He now wonders whether that flag changes what the Claude API keeps after each call.

Strict tool use, which guarantees schema validation on tool names and inputs, is one half of structured outputs. It runs through the same grammar pipeline as JSON outputs (`output_config.format`), so one data-handling rule covers both on `/v1/messages`. They are eligible for zero data retention (ZDR), with qualifications. Restrictions apply to Covered Models, and the JSON schema is cached for up to 24 hours after it was last used.

Customers' messages and Claude's replies are not retained beyond the API response, apart from two cases: the model has its own data retention requirements, or retention is needed to comply with law or combat misuse.